Half the entries in a translation agency's change log read "Claude settings modified" with identical before and after values. The C# job behind the log writes an entry whenever a Slack channel's last-changed timestamp advances.

In the Claude Tag API (beta, Claude Enterprise organizations only), that timestamp is `updated_at`, spelled `UpdatedAt` in the C# and Go SDKs and `updatedAt` in Java and PHP. It moves when a setting changes through the API, in claude.ai, or in Slack. It can also move for a change that no response shows, and those moves produce the empty entries.

A later value is a reason to read the channel again, not proof that a setting changed. The job should call Get Slack Channel with the channel's `slch_` ID when `UpdatedAt` advances, compare the settings with its saved copy, and write a log entry only when they differ.